**Pixel coordinates in the prompt, normalization in code**

Absolute pixel coordinates state a position as a count of pixels from the image's top-left corner, and a Claude API prompt should ask for them explicitly. Claude does poorly with normalized coordinates, such as positions on a scale of 0 to 1000. An application that needs such a scale derives it from the pixel values, using the size at which Claude processed the image. In Python:

```python
x_norm = x / resized_width * 1000
y_norm = y / resized_height * 1000
```